**A 30-second ping to keep a Zoom WebSocket alive**

Every 30 seconds the example client gets a chance to ping Zoom and keep its connection alive. The ping is conditional, going out only while the socket is open:

```javascript
if (this.ws?.readyState === WebSocket.OPEN) {
  this.ws.ping();
}
```

Pinging ends in two situations, a `close` event on the socket or a call to `disconnect()`, both of which clear the 30000 ms interval through `stopPing()`. The class doing this is `ZoomWebSocketClient`, offered as the complete example by the websockets skill of the partner-built Zoom plugin in Anthropic's knowledge-work-plugins repository.